The sampling arguments `temperature`, `top_p` and `top_k` are deleted by default when Claude API code is upgraded to the `anthropic` Python SDK 1.x. An exception requires three conditions at once. The upgraded code must still send API version `2023-06-01`. The call must pin a model that accepts the setting, such as Claude Sonnet 4.6. The code must also visibly depend on the value, as with a documented determinism requirement or an A/B test on temperature. If any condition is missing, the argument goes.

```python
# Before
client.messages.create(..., temperature=0.2)

# After (default edit)
client.messages.create(...)
```